**Claude Code plugin hook loads with no errors but never runs. First thing to check?**

Run `/plugin` in your Claude Code session and open the plugin's details before you touch the hook's definition. Look for a note that begins `Its hooks.json hooks do not run`. That note means two enabled plugins share the same name, and the other one registered its hooks instead of the one you're looking at.

If no such note appears, move on to the hook itself: check its event name and matcher, then trigger the event with debug logging turned on to see whether it runs.